**Q: Edited my old comment to say `@claude steward`. Nothing happened, not even an emoji. Broken?**

Probably not. The edit is the likely cause. When a `@claude steward` comment on github.com gets no 👀 reaction, Claude Code's PR Steward has two things for you to check:

1. The command was posted as a new comment, not as an edit of an existing one.
2. The person who commented has write access to the repository.

Post a fresh top-level comment on the pull request that starts with the command:

```
@claude steward
```

If the new comment gets no 👀 either, confirm your write access. When the reaction does appear, the next thing to watch for is the `claude-pr-steward-watching` label on the pull request.